`sandbox_egress_restricted` tells the caller to move the request elsewhere. The Plugins API for Claude Enterprise organizations returns it with status 403 when the request came from a sandbox in which Claude runs code and that sandbox has restricted network access. The fix is to send the request from outside the sandbox.

```json
"details": {
  "error_code": "sandbox_egress_restricted"
}
```